**Which Graph permissions sit behind Claude reading mail and calendars? And why MailboxSettings.Read?**

The Microsoft 365 connector for Claude has four read-only Outlook tools for work or school accounts, with these main permissions:

| Tool | Purpose | Permission |
|---|---|---|
| `outlook_email_search` | Search email with sender/date filters | `Mail.Read` (`Mail.Read.Shared` for shared mailboxes) |
| `outlook_calendar_search` | Search calendar events | `Calendars.Read` (`Calendars.Read.Shared` for shared calendars) |
| `find_meeting_availability` | Find available meeting times | `Calendars.Read.Shared` |
| `outlook_find_available_time` | Find open times for a meeting with other people | `Calendars.Read.Shared` |

`MailboxSettings.Read` supplies the user's time zone. Tools that work with dates or times use it when it has been granted.